The claude-tag-oncall plugin for @Claude in Slack can use four further connections beyond code, metrics, errors and paging. Tickets (Jira, Linear) let "Open items" link to something that tracks them. Runbooks and docs (Notion, Confluence, Google Drive) supply the team's own first checks and mitigation steps instead of generic ones. Feature flags (LaunchDarkly or similar) show flag flips near onset and the fastest-to-undo mitigation when one lines up. A status page shows what customers have already been told, plus upstream vendor status for "is it us or them".